Under Anthropic's customer-managed encryption keys (CMEK), data keys travel between Anthropic and your cloud. Data keys are what Anthropic uses to encrypt your stored data, and your own key wraps and unwraps them. Your key remains inside your key management service (KMS) at all times, and Anthropic holds no copy of it. The stored data is never sent to the KMS either.